**I'm drafting my first protocol and wondering how paper worksheets relate to the electronic forms. What does the NIH/FDA template suggest saying?**

The example text for Section 10.1.9.1 of the NIH/FDA clinical trial protocol template, found in Anthropic's anthropics/healthcare repository, makes three points. All source documents should be completed in a neat, legible manner so that the data are interpreted accurately. Hardcopies of the study visit worksheets are provided as source document worksheets, used to record data for each enrolled participant. Data recorded in the electronic case report form (eCRF) that derive from source documents should be consistent with the data on those source documents. The wording is offered as a guide, and it can be used as written, tailored to the trial or deleted if it does not fit.